Diego built an unattended job to switch on the tools that colleagues at his engineering firm ask to use in Claude. It fails on every new connector he tries, whichever one it is.

His job calls the Admin API's Approve Connector Request endpoint, `POST /v1/organizations/connector_requests/{directory_connector_id}/approve`, and receives HTTP 400 with `legal_attestation_required` in `error.details.error_code`. This code means the organization must accept legal terms each time it enables a connector. Only a signed-in owner can accept them, so the connector cannot be enabled through the API.

Diego changes the job to hand these cases to an owner. An owner who enables the connector in claude.ai approves the Connector Request, which gathers members' requests for that connector. The Connectors API is in beta (`anthropic-beta: ce-connectors-2026-09-16`) and serves Claude Enterprise organizations only, excluding those with HIPAA readiness enabled.